**Telemetry off and auto mode's checks**

Turning telemetry off in Claude Code is one way a session ends up not fetching feature flags. On v2.1.282 or later, with a direct connection to the Anthropic API, that affects how auto mode gets actions reviewed: whatever type of session it is, the default is to ask the server to check them inside the model requests instead of sending separate classifier requests. That default is server-side classifier review.